When the platform swaps out a projected token on disk, a workload calling the Claude API through Workload Identity Federation uses the replacement at its next token exchange. Kubernetes does this kind of swap with service-account tokens, rotating them well before the time in their `exp` claim. The pickup is automatic because the Anthropic SDK, at each exchange, rereads the file set in `ANTHROPIC_IDENTITY_TOKEN_FILE`.